**Incident review: a failing build that Claude could not see**

*Background.* A team gave `claude-opus-5-6` shell access through the Claude API bash tool (`bash_20250124`) to compile a project and run its tests. Build commands, tests and development tools are among the jobs the tool suits, alongside system automation, data processing and environment setup.

*What happened.* The compiler printed its errors to standard error. The application's handler captured standard output only, so the result it sent back was empty, and nothing in the conversation showed why the build had failed.

*How the exchange is meant to run.* Each bash tool call is a round trip in four steps:

1. Claude's response contains a `tool_use` block holding a `command`.
2. The application executes that command in its own bash session.
3. The application sends the output to Claude in a `tool_result` block.
4. Claude asks for a further command in the same session, or answers in text.

*What worked.* Steps 1 and 2 were correct. The handler watched for `stop_reason: "tool_use"`, picked out the `tool_use` block whose `name` was `bash`, and read the command from `input.command`. A smoke test that asked for the Python files in the current directory had produced this input and passed:

```json
{
  "command": "ls *.py"
}
```

That listing arrived on stdout, so the smoke test never exercised the missing stream.

*Root cause.* Step 3 was incomplete. A bash `tool_result` is supposed to carry stdout and stderr together.

*Fix.* The handler now collects both streams for every command and returns them in one `tool_result`. The team also added a test command that writes only to stderr and checks that the text reaches the result.